Broad searches on Fatima's news archive tool come back as enormous blocks of text. She wants one fixed ceiling on response size that every tool on her server can refer to.

Her project is an MCP server on v1 of `@modelcontextprotocol/sdk`. The Node/TypeScript guide in the mcp-builder skill of the anthropics/skills repository covers that version, and only projects already depending on v1 should use it. To prevent overwhelming responses, it says to add a `CHARACTER_LIMIT` constant at module level in `constants.ts`:

```typescript
// At module level in constants.ts
export const CHARACTER_LIMIT = 25000;  // Maximum response size in characters
```

The value 25000 is the maximum response size, measured in characters. Because the constant is exported, Fatima's tool code can use it from that one file. The guide's search example compares the generated text against it with `result.length > CHARACTER_LIMIT` and truncates the response when that check is true.